**Billing question. My request logs show reasoning from past turns going to Claude Sonnet 4.5. Is what I log the same as what gets processed and charged?**

Not on this model. Claude Sonnet 4.5, on platforms that still serve it, keeps only the thinking of the turn in progress by default. After a user message that isn't a tool result, the conversation you sent and the conversation the Claude API processes differ: the thinking blocks in earlier assistant messages are left out, and the request is handled as if they had never been there.

Those stripped blocks aren't billed and don't use the context window. The side effect is on prompt caching, where messages miss from the first removed block. Claude Haiku 4.5, Claude Opus 4.1, Claude Opus 4, and Claude Sonnet 4 share this default.